A member might propose that their Claude plugin be **Installed by default** and then find it approved as **Available to install**. That is possible because the reviewer sees the suggested install option and may alter it ahead of approval; the third option on offer is **Required**. Members of a Team or Enterprise organization make this proposal when they submit a plugin for the organization's library and the **Publishing** setting is **Requires review**.